A museum catalog app automatically sends "try again" whenever the agent halts. Usually the artifact lookups survive, yet now and then the nudge kills them.

In Claude Managed Agents (beta) with async tools, a message's effect on the agent's scripts depends on the stop and the thread. On the primary thread, only one stop makes the next message end scripts: an `exhausted` error from outside a model request, meaning a `session.error` event whose `retry_status` type is `exhausted`. New calls can run until then. On a subagent's thread, the next message to it ends scripts after any stop except the budget.

Three conditions apply on both kinds of thread. The message must come before the thread goes idle. A script waiting only on the application's answer stays open. An error that comes as a thread starts to run again falls outside this rule.